Which of your organizations and workspaces record Anthropic personnel access to covered data? Your Anthropic account team can answer that. The answer only grows over time, because this recording can't be turned off after it has been turned on. The feature is Access Transparency, one of the main changes to understand before adopting the Enterprise Frontier Safeguards (EFS) beta on Claude Platform on AWS.